Before wiring Claude into a geography trivia kiosk, a Java developer wants to send one simple question and confirm that an answer comes back.

In the Anthropic Java SDK, a request is described by a `MessageCreateParams` object and the reply arrives as a `Message`. The builder takes the model id, a token limit given as a `long`, and the user's text.

```java
import com.anthropic.client.AnthropicClient;
import com.anthropic.client.okhttp.AnthropicOkHttpClient;
import com.anthropic.models.messages.MessageCreateParams;
import com.anthropic.models.messages.Message;

AnthropicClient client = AnthropicOkHttpClient.fromEnv();

MessageCreateParams params = MessageCreateParams.builder()
    .model("claude-opus-5-6")
    .maxTokens(16000L)
    .addUserMessage("What is the capital of France?")
    .build();

Message response = client.messages().create(params);
```

Both types are imported from `com.anthropic.models.messages`, the package that goes with `client.messages()`. A second `MessageCreateParams` exists in `com.anthropic.models.beta.messages` for `client.beta().messages()`, so the developer should check that the import matches the path being called.